A merchant monitoring payment performance on Pine Labs can ask Claude for the transaction success rate across a recent window. The question is phrased in ordinary language and answered from the merchant account that has been connected. This success-rate check is one of the capabilities listed for Pine Labs Payments Assistant, a plugin in the Claude marketplace.